**Reading Claude Platform EFS pages as an Amazon Bedrock platform**

Enterprise Frontier Safeguards (EFS) keeps retained prompts and responses in customer-controlled storage. The general EFS documentation that Anthropic's Amazon Bedrock platform guide links to was written for Claude Platform. A company that offers EFS to its end customers through Amazon Bedrock can still use those pages, provided that it translates them in four areas: workspaces, storage setup, Safety Case delivery and Safety Case alerts.

Workspaces need two translations. When a page talks about a workspace with EFS on, the Bedrock equivalent is the end customer's project, which lives in the platform's AWS account and is linked to a user profile that identifies that end customer to Anthropic. When a page talks about a workspace without EFS, the Bedrock equivalent is sending the request without a project.

Storage instructions change as well. On Amazon Bedrock the platform sets up storage through AWS, for example by saving a bucket and key on each project with `aws bedrock put-project-data-retention-storage`.

Safety Cases are raised when automated review finds possible misuse. On Amazon Bedrock, files are the only form in which they come: a Case file that lists the flagged transcripts appears in the bucket under `review-cases/`. A platform that wants to hear about a new Case uses S3 event notifications.